An Anthropic MCP tunnel needs one component to connect out to the Anthropic tunnel edge and another to handle the traffic that arrives. The outbound-only connection is made by the tunnel agent, cloudflared, which lives in the same network namespace as the proxy. Terminating the inner TLS handshake with a user-controlled certificate, validating upstream IPs and routing by hostname are the jobs of Anthropic's proxy, mcp-proxy. Both run in the stack that `/create-docker-mcp-tunnel` (mcp-tunnels plugin) creates.